Who on the team could read the signing key? A museum's engineer asks this before letting several contractors into the Kubernetes namespace that links claude.ai to the collection catalog server. Nobody created certificates by hand, so the engineer doesn't know where they would end up.

For an MCP tunnel in Claude Enterprise installed with Helm and the **Setup token** option, the install starts by running the setup component. That component can create a certificate authority (CA) and a server certificate for the stack's proxy, and it adds the CA through the tunnel certificate API, which is in beta. It stores its CA and the server certificate in the Secret named `mcp-tunnel`. Everyone with read access to the namespace's Secrets can therefore read the CA key. If that key must stay out of the deployment, the **Your own server certificate** option is the one that fits.